After my new rules are live in Tres Finance, how do I know the journal actually looks right?

Step 7.5 of the tres-erp-rule-suggestions skill, in the TRES Finance plugin for Claude Code, covers this, and it is optional but recommended. Claude offers to export a fresh presync report, the XLSX export that shows how the current rules map transactions to accounts. If you agree, it checks four things: `no_account_matched` equals 0, which means full coverage; clearing accounts have a near-zero net; no unexpected accounts appear; and the volume falling to the default rule is reasonable, meaning only edge-case transactions land there.